Tool use in the Claude API, where Claude requests an operation and code runs it, does not fit every task. It is unnecessary when the model can answer from training alone: summarization, translation and general-knowledge questions need no tool round trip. It is also a poor fit for one-shot Q&A with no side effects, because with nothing to run there is nothing for a tool to do.